**We have a full brand style guide, many pages long. What's the right way to get Claude Tag to write to it? Should I summarize each chapter into memory?**

Point Claude Tag at the document itself. You have two options: link the style guide in the Slack channel, or store it in a connected tool that Claude can read. Knowledge and docs connections include Google Drive, Notion and Confluence, and `@Claude what can you access from this channel?` shows what the channel has.

Avoid re-describing the guide's contents in channel memory, the store filled by "remember for this channel" messages. Long entries there crowd out everything else, so memory suits short rules, like which spelling of "signup" is the noun.